When developers reach a spend cap enforced by the Claude apps gateway, their requests are blocked, and they need a way to ask for more. Anthropic's suggestion is to pair the count of blocked requests with the ticketing system the organization already uses, so a developer can request a higher cap there. That count appears on a typical Claude Code adoption view in Google Cloud Monitoring, next to total tokens consumed, sessions in the last 24 hours and the number of active developers.